Service account keys are one of three types of Developer API key for the Claude API, next to personal keys and legacy workspace keys. What sets the type apart is its **Linked account**, the Claude Console setting for who a key acts as: here it points to a service account. Access to this choice is restricted. In the **Create key** dialog, an organization admin can select a service account, and no other role can.